Claude Opus 5.6 thinking blocks are unreadable to Claude Fable 5.2. When a conversation moves from `claude-opus-5-6` to `claude-fable-5-2`, the API drops those blocks and raises no error. A conversation that depends on its earlier reasoning should therefore be finished on Claude Opus 5.6. The limit runs one way only: switching from Claude Fable 5.2 to Claude Opus 5.6 keeps the reasoning.